`CompleteRequestParams` describes the parameters of a `completion/complete` request, which a client sends to a server to get completion options, in the Model Context Protocol (MCP) schema version 2026-07-28. Three fields are required: `_meta` (a `RequestMetaObject`), `ref` and `argument`. The fourth field, `context`, is optional and may be left out.

```ts
interface CompleteRequestParams {
  _meta: RequestMetaObject;
  ref: PromptReference | ResourceTemplateReference;
  argument: { name: string; value: string };
  context?: { arguments?: { [key: string]: string } };
}
```